Listing a Skill such as `xlsx` in a Claude API request is not enough by itself, because Claude builds the file by running code. In the Anthropic Python SDK, as shown in the Claude Cookbook tutorial of October 14, 2025, the call goes through the beta method `client.beta.messages.create()` with `code-execution-2025-08-25` among the `betas` values, and the request carries this entry:

```python
tools=[{"type": "code_execution_20250825", "name": "code_execution"}]
```

That entry enables the code execution tool, which is mandatory whenever Claude Skills are used.